**Which class retries Claude refusals in Go, PHP, Java or C#?**

A Go program that creates `&betafallback.BetaFallbackState{}` and passes `betafallback.WithBetaFallbackState(state)` is working with `betafallback.BetaRefusalFallbackMiddleware()`. PHP offers two routes for `new BetaFallbackState()`, the constructor's `state` or the `fallbackState` request option, and its class, `RefusalFallbackMiddleware`, has no `Beta` prefix. Java hands `BetaFallbackState.create()` to `RequestOptions.builder().fallbackState(state)` for `BetaRefusalFallbackInterceptor`. C# scopes `BetaFallbackState.Create()` with `using (state.Use())` for `BetaRefusalFallbackHandler`. All four are the Claude SDKs' client-side refusal fallback middleware, a beta feature that resends refused requests to other models.